A DevOps engineer is writing the setup script for a team's video bot. The developers told him they rely on the interface libraries shipped with the SDK samples, and each of those files ends in `.so.5`. He needs to know which extra filenames the script should create.

According to the Zoom Video SDK for Linux guide in the partner-built Zoom plugin (anthropics/knowledge-work-plugins), an app that uses the bundled Qt needs unversioned symlinks for five Qt5 libraries: libQt5Core, libQt5Gui, libQt5Network, libQt5Qml and libQt5Quick. Each link gives a `.so.5` file a plain `.so` name, and all of them belong in `lib/zoom_video_sdk`:

```bash
cd lib/zoom_video_sdk
ln -sf libQt5Core.so.5 libQt5Core.so
ln -sf libQt5Gui.so.5 libQt5Gui.so
ln -sf libQt5Network.so.5 libQt5Network.so
ln -sf libQt5Qml.so.5 libQt5Qml.so
ln -sf libQt5Quick.so.5 libQt5Quick.so
```

The guide marks this step "if using bundled Qt", which is the case for his team, so all five lines go into the script.